When data has to be gathered from several websites and there are no URLs to start from, a plain-language description of that data is enough for one Claude Code plugin. Its AI agent works autonomously, locating the data, navigating the sites and extracting the results. The plugin is Firecrawl, and the agent is started with this command:

```
/firecrawl:agent
```